**On my laptop, Claude Code warns me about a broken MCP entry, but the same `claude -p` command shows nothing in our CI logs. Where did the warning go?**

That difference is expected. When Claude Code skips invalid `--mcp-config` entries and you run the command yourself in a terminal, it prints a startup warning to stderr, followed by the reason for each skipped entry:

```text
Warning: 1 MCP server skipped due to invalid config:
```

If you redirect stderr, or a program such as a CI runner or an SDK host captures it, Claude Code prints no warning. It then reports the skipped entries only in the `mcp_server_errors` field of `system/init`, the session metadata event in `stream-json` output. In CI, check that field, because searching the logs for the warning text finds nothing.